**Q: Emailing recent sign-ups through RSVPify with Claude: possible?**

It is. Running a campaign to new registrants is among the uses that RSVPify's Claude marketplace listing gives for the RSVPify connector, which lets Claude work in the RSVPify event operations platform. The example prompt reads:

"Draft a welcome email to everyone who registered in the last 48 hours and is traveling from the New York"

The audience in that request is chosen by two conditions together: how recently a person registered, here within the last 48 hours, and where the person is traveling from, here New York. The prompt asks Claude to draft a welcome email for the people who meet both.